**Noise in a single-run effort sweep**

A single-run effort sweep on the Claude API replays each sample request once per effort setting, and its results carry noise. Differences of a task or two in pass rate, or of cents in mean cost, fall within that noise. The remedy is repeat trials at the settings in contention, and a proposal to run them should state what they will cost.